Several engineers at a mid-sized insurance software firm have asked their IT administrator, Grace, whether they can get Claude's help on the command line. The company already has a Claude Team plan and is weighing a move to Enterprise. Grace wonders whether terminal coding help is only for individual subscribers.

The answer is Claude Code, which puts Claude in the terminal to write, review, and ship code. It can be used with a Team plan and with an Enterprise plan, so the firm is on a supported plan today and would remain on one after switching. For instructions, Grace should read the Claude Help Center article "Use Claude Code with your Team or Enterprise plan," which is separate from the article for Pro, Max, and Ultra plans.